**Recording, transcription, and AI guides compared**

Several guides in the use-case index of `zoom-general`, a skill in the partner-built Zoom plugin of anthropics/knowledge-work-plugins, deal with meeting content. They differ in what they work on and what they produce.

| Guide | Works on | Task |
|---|---|---|
| Video SDK Bring Your Own Storage | Video SDK cloud recordings | Configure them to write directly to your own S3 bucket |
| Recording Download Pipeline | Recordings | Automate retrieval and storage |
| Raw Recording | Raw streams | Capture them for custom recording and processing pipelines |
| Recording & Transcription | Post-meeting recordings | Manage them along with transcript workflows |
| Scribe Transcription Pipeline | Files and archives | Use AI Services Scribe for on-demand file transcription and batch archive processing |
| Real-Time Media Streams | Live media and transcript streams | Consume them via RTMS |
| Transcription Bot (Linux) | Live meetings | Run Linux meeting bots for live transcription workloads |
| Meeting Bots | Meetings | Build bots for join, capture, and real-time analysis |

Timing separates the transcription options. Scribe transcribes files and archives, and "Recording & Transcription" applies after the meeting. RTMS (the Real-Time Media Streams product) and the Linux bot work with live content.

The index also lists guides for AI and assistance. A developer who wants summaries, transcription, or assistant logic drawn from Zoom data surfaces turns to "AI Integration". One who wants Zoom AI Companion capabilities in an app workflow turns to "AI Companion Integration". The remaining three in this group are "Team Chat LLM Bot", for a Team Chat bot with LLM-powered responses, "Customer Support Cobrowsing", for collaborative browsing between customer and agent, and "Form Completion Assistant", for guided form filling.